There are two ways to see what was said in a Claude Managed Agents session using the `ant` CLI's event commands. Following along in real time requires the event stream (`ant beta:sessions:events stream`) to be open before the message is sent, or early events are missed. Reading the text of events already recorded needs no such timing: the GJSON path `content.0.text` picks out the text, applied to the output of `ant beta:sessions:events list` for the session ID in `SID`.

```sh
ant beta:sessions:events list --session-id "$SID" \
  --transform 'content.0.text' -r --format json
```